`ack()` is the callback that Bolt for Python passes into every handler, and calling it tells Slack that an event was received. Slack retries anything not acknowledged within three seconds. The `app_mention` handler in the Claude Cookbook's data analyst bot therefore calls `ack()` first and moves the file upload, Claude Managed Agents session creation and streaming into `start_analysis` on a background thread.

```python
@app.event("app_mention")
def on_mention(event, say, ack):
    ack()
    ...
    threading.Thread(target=start_analysis, args=(channel, thread_ts, question, slack_file)).start()
```